**Q: I track tokens with `usage` on the TypeScript Agent SDK result, which I take to be the total for the whole run. My agent uses subagents. Is anything being missed?**

Yes, `usage` isn't a full total. On `SDKResultMessage`, the final message with `type: "result"`, `usage` covers the main agent loop only. It excludes subagent calls and auxiliary model calls, so your subagents' tokens are not in it. In streaming-input sessions it is also per-turn and does not accumulate.

Prefer `modelUsage` for token and cost accounting. It is keyed by model name and includes the main loop, subagents and internal calls such as compaction. In streaming-input sessions its totals are cumulative across turns, so read the latest result instead of summing across results.

```typescript
if (message.type === "result") {
  console.log("main loop only:", message.usage);
  console.log("per-model totals:", message.modelUsage);
}
```